**Q: I set an effort level in text chat with Claude. That carries over when I turn on voice mode, right?**

Not necessarily. Claude's voice mode, where you speak to Claude and hear it answer, can run at an effort level other than the one you selected for typed chat. Your text setting isn't a guarantee of what a spoken conversation uses.

To check or adjust it, open the model selector by tapping or clicking it while voice mode is active. If effort shows up as an option there, that is where you change it for voice. The control depends on effort appearing in that selector, so look for it during the voice conversation itself.